# Questions and Answers on the Marketing Plugin's brand-review Skill

These answers describe the guidance in the brand-review skill, invoked as `/brand-review` in Anthropic's Marketing plugin.

**Should a blog post and a marketing email sound alike?**
Their recommended tones differ. The skill suggests informative, conversational and educational writing for a blog, and personal, helpful, action-oriented writing for email marketing.

**Does it treat all social media the same way?**
No. LinkedIn posts are meant to be professional, thought-provoking and concise, whereas Twitter/X posts are punchy, direct and sometimes witty.

**How does the occasion change the tone?**
A product launch is excited, confident and forward-looking, while an incident or outage calls for a transparent, empathetic, accountable message. A customer success story is celebratory and specific, and it credits the customer. Thought leadership is authoritative, nuanced and evidence-based.

**Is "click here" acceptable link text?**
It is not, because link text should always be descriptive.

**What other formatting does the skill's style guide enforcement cover?**
It includes when to use H1, H2 and H3 headings, bold for emphasis, and italic for titles or terms. Image alt text requirements, callout or highlight box usage, and code formatting for technical brands are also on the list.

**Which spelling is preferred, "email" or "e-mail"?**
The skill's preferred terms list uses "email", with no hyphen. It likewise writes "website" as one word instead of "web site".

**Is "data" singular or plural?**
The list prefers singular "data is" over "data are", unless the publication requires the plural.